With no terminal at hand, the developer of a trivia quiz generator wants to make three changes from a browser: shut out an unreliable answers site, shorten the pages the agent pulls in, and tilt searches toward the United States. The site list is easy to find on the agent form, but the other two options seem to be missing.

The Claude Console splits these Claude Managed Agents settings (beta header `managed-agents-2026-04-01`) across two places. Allowed or blocked domains are set on the agent form, in the `web_search` and `web_fetch` rows of the **Built-in tools** card. `max_content_tokens`, which caps fetched content for `web_fetch`, and `user_location`, which localizes `web_search` results, are set in the **Raw** view of the agent's configuration.

So the developer blocks the site in both rows, opens **Raw**, adds `max_content_tokens` to the `web_fetch` entry, and adds `user_location` with `country` set to `US` on the `web_search` entry.